**I assumed that enabling risk detection on our self-hosted Claude Managed Agents server is all it takes to get emailed about risky agents. Is that right?**

Not quite: email alerts have their own prerequisite. To receive email alerts from risk detection, the feature that reviews agents' recent sessions for risks, you need to set up email on the self-hosted Claude Managed Agents server first. Do that before you turn on risk detection in the console.

Check results also appear in the console itself. The **Risk detection** page lists one row for each risk and agent after a check ends, with high risk at the top.